**Briefing: Model Choice and Published Data at Richpanel**

**Subject.** Richpanel is a helpdesk in which AI agents answer customer conversations. Its Richpanel AI listing in the Claude marketplace describes how customers pick a model and what data the company makes public.

**Model choice.** The model is the customer's decision. Richpanel customers choose whether their AI runs on Claude, GPT or Gemini, and Richpanel publishes how each model performs and what it costs.

**Volume reported.** Richpanel reported that it processed 735 billion tokens, which it also describes as more than 700 billion, in the 90 days through October 5, 2026. That volume was spread across 12.6 million AI conversations. These are Richpanel's figures and apply to that 90-day window.

**Where the data is.** Richpanel makes the data public in two places:

- the AI model leaderboard for customer support, at https://www.richpanel.com/leaderboards/models
- the customer support benchmark, at https://www.richpanel.com/leaderboards/support-benchmark

**Reports through Claude.** Separately from the public pages, the Richpanel AI connector for Claude pulls reports in a single request. They cover volume, first response, resolution time and CSAT (customer satisfaction score). The connector can also compare the AI against the human support team, so a support lead can set Richpanel's AI and the team's own staff side by side.